**One handler for every unfinished advisor call, or two?**

*Experienced with agent loops, new to Claude's advisor tool. If the advisor hasn't answered yet, do I always respond the same way?*

You need two branches, chosen by `stop_reason`. In the beta advisor tool on the Messages API, a call is unfinished when its `server_tool_use` block has no `advisor_tool_result`.

- `"pause_turn"`: append the assistant message unchanged and resend, using the same advisor tool and the `advisor-tool-2026-03-01` header.
- `"tool_use"`: the executor model also called one of your client tools in that turn. Return your `tool_result` blocks as you normally would, and the advisor call runs at the start of that request.

Keep the advisor in `tools` for both. Requests that enable Resumable Messages (beta) continue `pause_turn` with a resumption token instead.